**How many access-to-justice tools are in the Claude for Legal gallery, and who built them?**

Anthropic's Claude for Legal gallery, introduced on October 28, 2026, includes nine access-to-justice artifacts, which are interactive tools used and shared in Claude. Five of the nine were built by nonprofit and public interest organizations that Anthropic supported with Claude credits. Four organizations account for those five: Zealous built Criminal Charge Reality Check, Mobile Pathways built Immigration Papers Reader, The Access Project built Record Clearance, and Rising for Justice built two, Rent Ledger Reviewer and Record-Sealing Screener.